Kwame, a backend developer at a travel booking firm, is writing type definitions by hand for the Claude API's beta organization endpoints. He needs to know how many shapes the on-or-off state of the compliance configuration can take, so that his branching code covers every case.

There are two. In the Claude API's beta Compliance Settings, `BetaComplianceSettingsState` is a union, meaning a value is one of several listed object types. It is either a `BetaComplianceSettingsStateEnabled` object or a `BetaComplianceSettingsStateDisabled` object. The enabled object has `type: "enabled"`, with a default of `enabled`:

```json
{ "type": "enabled" }
```

The disabled object has `type: "disabled"`, with a default of `disabled`:

```json
{ "type": "disabled" }
```

Each variant has its own fixed `type` string, so Kwame can branch on that field. Two branches cover all of `BetaComplianceSettingsState`.